Asking "Show me my sleep patterns over the past two weeks" in the Claude iOS app brings up a permission prompt for health data, unless access was already given. Once the user allows access, Claude examines the Apple Health records and explains the trends, frequently with a chart. The insights do not amount to medical guidance, because Claude is not a medical device, and a licensed professional should always be consulted. This ask, permit and analyze sequence is how Claude's iOS health features work; they are a beta limited to Pro, Max and Ultra plans in the US.